Amara is writing a request that asks Claude to invent test values for her travel-itinerary prompt. The request has to list the template's placeholder names, one per line, and her hand-typed list goes stale whenever the template changes.

In the Claude Cookbook notebook "Generate synthetic test data for your prompt template" (August 16, 2024), the Python function `construct_variables_names` builds that list. It takes the variables, the placeholders in double curly braces, and joins their names with newlines:

```python
import re

def extract_variables(prompt_template):
    pattern = r"{{([^}]+)}}"
    variables = re.findall(pattern, prompt_template)
    return set(variables)

def construct_variables_names(prompt_template):
    variables = extract_variables(prompt_template)
    return "\n".join(variables)
```

For a template containing `{{city}}` and `{{budget}}`, Amara gets a single string with `city` and `budget` on separate lines, derived from the current template on every call.